Analysts using a spreadsheet cleanup assistant stare at a spinner while Claude Fable 5.2 works through one tool call after another. The developer already detects these quiet runs and needs a way to nudge the model at that moment.

A turn-scoped system message fits. It is a system message placed partway through the conversation and marked `clear_at: "next_user_message"`, so that it applies to the current turn. The feature is in beta and needs the `mid-conversation-system-clear-at-2026-08-21` header. After several tool-calling steps give the user nothing to read, the application appends the message after the latest tool results, with this suggested text:

```text
The user hasn't heard from you in a while: say in a few words what you're doing, then continue.
```

The technique works only where the platform supports mid-conversation system messages.